A developer who wants to run Claude Managed Agents on their own server has two possible starting points. If one of their Claude Console organizations was already given access, they sign in at platform.claude.com and change to that organization. If none of them has it, the next move is a request to their Anthropic account team, which is the route for getting self-hosted Claude Managed Agents.